A staff directory app at an architecture firm shows each person's Claude courses on their profile. The developer matches course records to people by email, and the match fails whenever a record has no address.

In a Claude Academy enrollment from the Admin API, the `actor` object identifies who enrolled. Its `actor.email_address` holds the member's verified email address and is `null` when the member has none, so it can't serve as the join key for everyone. The better key is `actor.user_id`, the same user ID that the Admin API's List members call returns.

Both fields exist only when `actor.type` is `user_actor`, the type for a member. Anthropic can add other actor types, so the app should check `actor.type` first, read `user_id` and `email_address` only for a `user_actor`, and handle any other type separately.